Priya builds internal tools for a catering company. Her Zoom chat bot shows kitchen managers a button to confirm an order and a short form to request supplies. She has to tell a click apart from a completed form when either reaches her server.

The two actions produce different webhook events, which are requests that report user activity to the bot's server. The Team Chat webhook events reference in the partner-built Zoom plugin, found in Anthropic's knowledge-work-plugins GitHub repository, gives these names for the Zoom Chatbot API:

- `interactive_message_actions` is sent when a user clicks a button.
- `chat_message.submit` is sent when a user submits a form.

Priya sends `interactive_message_actions` to her order confirmation code and `chat_message.submit` to her supply request code. The spelling differs in style, since the form event contains a dot and the button event uses only underscores.